The maintainer of a dental-supply shop's product-question bot removed the wrong Claude credential by mistake. Later a colleague queries the organization's keys, sees the removed one in the results and suggests that it can be restored.

It can't. **Delete** on the API keys page of the Claude Console permanently ends a Developer API key, the secret that a request uses to call Claude. The entry that the colleague found is expected: List API Keys in the Admin API, which manages an organization, keeps returning deleted keys and marks them with `status: "archived"`. Appearing in that list doesn't mean the key is recoverable.

The bot needs a newly created key, deployed wherever it read the old one. When the maintainer next wants to stop a key and keep a way back, **Disable** is the action that can be undone.